A freelance bookkeeper, Luis, keeps some Google Sheets that he created himself and also edits a budget file that a client shared with him. Before asking Claude to work in them, he wants to know how access is granted and which files are covered.

For the Autosheet plugin in the Claude marketplace, which runs a spreadsheet agent directly in Google Sheets, authentication happens through OAuth. The listing explains it this way: "you grant access to your own Google Sheets." Luis is therefore the one who authorizes the connection.

The condition for a given file is edit access, since Autosheet works with any spreadsheet the user can edit. That covers the sheets Luis made and also the client's budget, because he can edit it. With access granted, he gives Claude a prompt and the URL or ID of the spreadsheet he wants the agent to work on.